Deviation handling, publication and data sharing, investigator conflicts of interest, and remaining study-specific matters each get their own numbered part in a protocol drafted by Claude: Section 10.10 (30 lines), Section 10.11 (40 lines), Section 10.12 (30 lines) and Section 10.13 (20-40 lines). Such a draft is a preliminary protocol, not an official determination or approval by FDA or an Institutional Review Board. The line counts and content come from `04-protocol-operations.md`, the operations step of Anthropic's clinical-trial-protocol skill in the anthropics/healthcare repository on GitHub.